Contributor is the entry role on the Model Context Protocol (MCP) contributor ladder defined in SEP-2148 (created 2026-01-15). It covers anyone who contributes to MCP, and its minimum timeline is listed as immediate. The key privileges of a Contributor are submitting issues, submitting pull requests (PRs) and participating in discussions. Privileges such as triage rights and merge rights belong to later roles on the ladder.